**Worked example: splitting Claude Managed Agents permissions between two roles**

A team on Claude Platform on AWS has a release pipeline that maintains agents and skills, and an application that runs sessions. Each gets its own IAM role with actions from the `aws-external-anthropic` namespace.

The pipeline creates agents with `POST /v1/agents` (`CreateAgent`), lists them with `GET /v1/agents` (`ListAgents`), edits one with `POST /v1/agents/{id}` (`UpdateAgent`), and archives one with `POST /v1/agents/{id}/archive` (`ArchiveAgent`). To view an agent or its versions, at `GET /v1/agents/{id}` and `GET /v1/agents/{id}/versions`, `GetAgent` suffices.

For skills, the pipeline calls `POST /v1/skills` (`CreateSkill`) and `GET /v1/skills` (`ListSkills`). `GetSkill` lets it read a skill, list the skill's `/versions`, read `/versions/{version}` and download `/versions/{version}/content`. Publishing a version with `POST /v1/skills/{id}/versions` takes `UpdateSkill`. The team withholds `DeleteSkill`, which authorizes `DELETE /v1/skills/{id}`. The pipeline can still remove individual versions, because `DELETE /v1/skills/{id}/versions/{version}` also falls under `UpdateSkill`.

The application role receives these session actions:

```text
aws-external-anthropic:CreateSession
aws-external-anthropic:ListSessions
aws-external-anthropic:GetSession
aws-external-anthropic:UpdateSession
aws-external-anthropic:ArchiveSession
```

`CreateSession` and `ListSessions` authorize `POST` and `GET` on `/v1/sessions`. `GetSession` and `UpdateSession` authorize `GET` and `POST` on `/v1/sessions/{id}`, and `ArchiveSession` authorizes `POST /v1/sessions/{id}/archive`. `DeleteSession` is left out, so the role is not granted `DELETE /v1/sessions/{id}`; archiving and deleting are independent permissions. In CloudTrail, every agent, skill and session action here is a Data event (a data-plane operation).